**Postmortem: three rejected fixes for a standup bot on Claude Managed Agents**

*Background.* Our standup bot runs as a Claude Managed Agents session and posts a daily summary to Slack. We stored the Slack incoming-webhook URL's secret in a vault, the Managed Agents credential store, as an `environment_variable` credential. No summary was posted.

*Cause.* Vault substitution touches request headers and the request body. A webhook carries its secret in the URL path, where substitution never happens, so this kind of endpoint cannot be vaulted at all.

*Rejected fix 1: paste the webhook URL into the user message.* Anything written in a user message or the system prompt stays in the session's event history, and the secret would stay with it.

*Rejected fix 2: debug with an endpoint that echoes request headers.* Sandbox code cannot read a vaulted secret, even under prompt injection, because the secret is attached after the request has left. Responses return unredacted, though, so an echo service on the allowed list would hand the real value back to the sandbox. We allow only hosts we trust.

*Rejected fix 3: keep the design and move to our self-hosted sandbox.* `environment_variable` credentials are not yet supported there.

*What works.* In the cloud environment we switched to header-based authentication: `chat.postMessage` with a bot token in the `Authorization` header.

For the self-hosted variant we registered a custom tool, which is a tool that our own application executes. The agent emits `agent.custom_tool_use`. When the call is allowed, our orchestrator, which already holds the token, makes the Slack request and answers with `user.custom_tool_result` on the same authenticated event stream. This exposes no public endpoint, and the token never enters the sandbox.